**My UI sits blank until a Claude Managed Agents session emits the whole message. Can I show the text while the agent is still writing it?**

Yes, with event deltas, which session event streams have supported since June 30, 2026. They are opt-in: add the `event_deltas[]` query parameter when you open the stream at this endpoint:

```
GET /v1/sessions/{session_id}/events/stream
```

Once you opt in, the stream carries `event_start` and `event_delta` events. These give you a preview of an agent message's text during generation. The complete message still arrives afterward as an `agent.message` event, so you can render the preview immediately and replace it with the full message when that event lands.